**Could a Claude widget ever display a password or a card number?**

*I want an inbox widget on my iPhone and I'm curious what might land on my Home Screen.*

It's possible. Claude is told not to show passwords or bank, card, or government ID numbers in a custom Claude for iOS widget. However, text that comes from a connected app (a connector) can still show one. If your widget displays text from a connected email app and a message contains a password, that password could appear in the widget.

This applies to the custom widgets that Claude builds for you in a chat, which are in beta on the Pro, Max, and Ultra plans.